The OpusClip plugin for Claude accepts two kinds of input for AI clipping: a video file or a YouTube URL. After the user submits one of them, the resulting clips and their transcripts can be read. According to its Claude marketplace listing, OpusClip works on the footage that the user provides.